**One failure, two kinds of error text**

Results for a browser turn that breaks midway contain two different messages. The call that failed reports whatever error your application writes; the calls behind it never run and each receive a fixed sentence:

```json
{
  "type": "tool_result",
  "tool_use_id": "toolu_01FkP8rTz6uYh2mNq4LsXw7v",
  "toolset_name": "browser",
  "is_error": true,
  "content": "Not executed: an earlier action in this turn failed."
}
```

The Claude API's browser use tool calls such a multi-call turn a batch action. It looks like parallel tool use but its blocks run sequentially, in order.